**What enabling `Bash` lets a Claude Agent SDK agent take on**

`Bash`, the terminal-command tool in the Claude Agent SDK, lets an agent handle tasks that require running code. With it enabled, one prompt can ask for tests to be written, executed and repaired. This Python example targets a file named `utils.py`:

```python
import asyncio
from claude_agent_sdk import query, ClaudeAgentOptions


async def main():
    async for message in query(
        prompt="Write unit tests for utils.py, run them, and fix any failures",
        options=ClaudeAgentOptions(
            allowed_tools=["Read", "Glob", "Bash"], permission_mode="acceptEdits"
        ),
    ):
        print(message)


asyncio.run(main())
```

`allowed_tools` pre-approves `Bash`, and `"acceptEdits"` auto-approves the file edits.